# Questions from a team moving off the Claude API to Claude Models on Google Cloud (Anthropic managed)

Claude Models on Google Cloud (Anthropic managed) is the Claude API, run by Anthropic and reached through a Google Cloud project. Teams that already call the Claude API directly tend to ask the following.

**Do we rewrite our request bodies?**
No. The body, the response, streaming, and the `anthropic-version` and `anthropic-beta` headers all work as they do on the Claude API. Request size is the single exception, because Messages and Token Counting requests have a lower limit on this offering.

**Then what does change?**
Three things change. Requests go to a project-scoped URL on `claude.googleapis.com` and no longer to `https://api.anthropic.com`. The credential is a Google access token in an `Authorization: Bearer` header, so you must not send `x-api-key`. The workspace ID sits inside the URL, so you must not send `anthropic-workspace-id` either.

**Can we reuse code samples written for the Claude API?**
Yes. An SDK sample builds the Claude API client and reads an API key, so swap its import and its client constructor for the Google Cloud ones. In Python, the replacement client is `AnthropicGoogleCloud`, which is in beta. A cURL sample needs the three edits above: the new base URL, the Bearer token in place of `x-api-key`, and the workspace ID in the path.

**Are the model names different?**
They are identical. An ID such as `claude-sonnet-5-6` is the same string on both services.

**Is there a separate deprecation calendar to track?**
There isn't one. The offering follows the Claude API's model lifecycle schedule.

**What happens if we name a model that our Anthropic organization can't access?**
The request returns a 404 `not_found_error`.